**Measuring input size when a Claude API request uses tool search**

To learn how many input tokens a Claude API request consumes when it includes server tools, cap its output at one token and look at the input it was billed for. The setting is:

```
max_tokens: 1
```

Expect a small charge, since the model actually runs. The detour is needed because the usual tool for sizing input, the token-counting endpoint, does not accept server tools. It matters, for example, when comparing input size before and after adopting tool search with `defer_loading`.